Olu, a data engineer, hears a colleague mention "cases" stored alongside copies of transcripts from their Anthropic workspace. He doesn't know what a case is or how to find out where those copies end up.

Both answers sit in the `anthropic_beta_workspace` data source of the Anthropic Terraform provider. `inference_data_privacy.transcripts_storage` says where copies of the Workspace's transcripts and its cases go, and cases are Anthropic's safety findings about those transcripts. The attribute has three nested attributes: `external`, `internal` and `none`. A recent change may not have taken effect yet. It has a value only if the corresponding feature is enabled, and Terraform reads it only with `efs-2026-10-01` in `betas`.

```hcl
data "anthropic_beta_workspace" "pipeline" {
  workspace_id = var.workspace_id
  betas        = ["efs-2026-10-01"]
}

output "transcripts_storage" {
  value = data.anthropic_beta_workspace.pipeline.inference_data_privacy.transcripts_storage
}
```